**Replay protection in the jwt-bearer exchange**

Replay protection for workload identity federation on the Claude API works by allowing each token's `jti` claim to be used a single time in the jwt-bearer exchange. It is on by default for a newly registered OIDC issuer. An exception applies even when it is enabled: an assertion that has no `jti` claim is still accepted, with no single-use check. The per-issuer setting behind this behavior is `check_jti`, an optional body parameter of `POST /v1/organizations/federation_issuers`.